Zero data retention for Claude Code changes what a Claude Enterprise organization sees in its analysis of team usage. With that arrangement in place, Claude Code does not appear in smart reports. The feature remains usable for the other products, so such an organization's smart reports cover chat and Claude Cowork only.